A `tool_result` block that serves as a progress update in async tools on the Claude Messages API has four fields. `type` is `"tool_result"`, `tool_use_id` names the earlier call that is still in progress, `content` holds the new output, and `status` is `"running"`. For a test run identified as job 12, the block reads:

```json
{
  "type": "tool_result",
  "tool_use_id": "toolu_01",
  "content": "Job 12: 120 of 228 tests done so far. FAILED test_login",
  "status": "running"
}
```